**Who approves actions in an unattended scheduled run**

In a new session that a Claude Code cloud scheduled task starts on Anthropic's cloud, actions that would normally wait for you are instead allowed or blocked by a classifier model. That arrangement is called auto mode, and such sessions start in it whenever it is available. It can be unavailable, for example when an organization has switched it off or when the model chosen for the task lacks support; the run then stays in whichever permission mode it was launched with. Cloud scheduled tasks, previously routines, are in research preview.